`f.id`, on an item from `client.files.list()`, holds a Claude Files API file ID, a string shaped like `file_011CNha8iCJcU1wXNR6q4V8w`. The TypeScript SDK's single-file methods, `client.files.retrieveMetadata`, `client.files.delete` and `client.files.download`, accept that string directly as their argument. All of these calls need SDK 0.119.0 or later and no beta header. Amazon Bedrock and Google Vertex AI lack the Files API.

```typescript
import Anthropic from "@anthropic-ai/sdk";

const client = new Anthropic();
for await (const f of client.files.list()) {
  const meta = await client.files.retrieveMetadata(f.id);
  console.log(f.id, meta.filename);
}
```